# Timeline: a BigQuery job from submission to cleanup

These stages follow the BigQuery REST API as documented by the bigquery-api skill in Anthropic's claude-tag-plugins repository. Paths are relative to `https://bigquery.googleapis.com/bigquery/v2`, and `{p}` is the project.

**1. Submit.** A client calls `jobs.insert` with `POST /projects/{p}/jobs`. Submission is asynchronous. The body pairs a `configuration` object with a `jobReference` holding `projectId`, `jobId` and `location`, and providing the `jobId` is what makes the insert idempotent.

**2. Poll.** `jobs.get`, at `GET /projects/{p}/jobs/{jobId}` with a `location` parameter, reports progress. The field `status.state` reads `PENDING`, `RUNNING` or `DONE`. The response also returns `status.errorResult`, `status.errors[]` and `statistics`.

**3. Cancel, if needed.** `POST /projects/{p}/jobs/{jobId}/cancel` is the `jobs.cancel` method. It takes `location` and works on a best-effort basis only.

**4. Read the figures.** Once a query job has finished, `statistics.query` holds `totalBytesProcessed`, `totalBytesBilled`, `cacheHit`, `totalSlotMs` and `numDmlAffectedRows`, along with `queryPlan`, a breakdown by stage.

**5. Find it again.** `jobs.list`, at `GET /projects/{p}/jobs`, returns a project's jobs. It can be narrowed by `stateFilter` (`pending`, `running` or `done`, in lowercase), `minCreationTime`, `maxCreationTime` and `parentJobId`. It also accepts `allUsers`, `projection` (`minimal` or `full`), and the paging parameters `maxResults` and `pageToken`.

**6. Clean up.** `jobs.delete`, called as `DELETE /projects/{p}/jobs/{jobId}/delete` with `location`, removes the metadata of a finished job.